Roughly an hour, down from weeks or months a few years before, was the time a developer could need to carry an idea into production. The number does not cover every case, because many ideas require lots of exploration before they can ship. These estimates describe Spotify and come from Niklas Gustavsson, its Chief Architect and VP of Engineering, who gave them in an Office Hours interview with Boris Cherny, the creator of Claude Code at Anthropic.